A team lead reviewing old session notes finds that a colleague's Claude Code mod occasionally started the same subagent twice, and the colleague had added a hand-made flag to guard against it. The Claude Code version explains the duplicates. Before v2.1.292, when Claude Code loaded a fresh copy of a mod's module (for example after the hooks worker crashed and was replaced), the `session.start` hook ran again and its `$.prompt.submit`, `$.command.run`, or `$.agent.spawn` call ran a second time. The prompt was submitted, the command run, or the subagent started twice. From v2.1.292, such a call resolves with the result of its first run, and Claude Code writes a line containing `its session.start ran again in a fresh copy`. The lead checks which version the colleague ran.